# How to build a bucket list app in Claude and turn it into plans

These steps follow "Build a custom bucket list," a Claude Academy use case for personal projects. Allow around 15 minutes. You need only a Claude conversation, with nothing to upload and no outside tools.

1. **State the concept.** The example describes an app where browsing life experiences feels like visiting a high-end boutique.
2. **Set the design bar.** Ask for something that looks like a world-class iOS app, with deliberate typography, spacing and hierarchy.
3. **List the features.** Include categories, a way to save items to "My List," a toggle between browsing and saved items, and satisfying selection interactions.
4. **Say what to fill it with.** Ask Claude to populate the app with experiences to browse.
5. **Try the result and keep talking.** Stay in the same conversation and send follow-ups to change the styling, add content or rework the categories.
6. **Add a route from list to action.** Request a "Make this happen" button on each saved card, and specify what it should do:

   - show a prompt that can be copied into a new Claude chat
   - include the experience name and your description in that prompt
   - ask Claude for help researching how to accomplish the experience

With that button in place, each saved card produces a prompt that already carries its context. Paste it into a fresh Claude chat to begin planning.